Cloud sessions, Claude Code on mobile, cloud scheduled tasks (`/schedule`), Ultrareview, Remote Control, MCP events, the Chrome extension, computer use, voice dictation, the `/access` command, and the `/eval-builder` command all require signing in to Claude Code with a claude.ai account. Artifacts has the same requirement and is available on the Pro, Max, Ultra, Team, and Enterprise plans. None of these features is reachable with an Anthropic Console API key or from a third-party provider.